# Runbook: making changes while Claude Fable 5.2 sessions are live

Claude Fable 5.2 and Claude Mythos 5.2 run a prefix check: if the `system` prompt, the `tools`, or an earlier message has changed since the model produced a thinking block, sending that block back returns a 400 error. Find your task below before touching a running session.

**Task: give the agent a tool or take one away.** Leave the `tools` array alone. Claude Fable 5.2 supports mid-conversation tool changes (beta), where a `role: "system"` message carries the addition or removal. Send the `inline-tools-2026-09-15` beta header on the Claude API, Claude Platform on AWS, Claude Models on Google Cloud (Anthropic managed), or Microsoft Foundry. The `mid-conversation-tool-changes-2026-07-01` header covers changes that name a tool by reference, on platforms that support it.

**Task: shorten a long session.** Don't delete old messages. Compaction on demand (beta, header `compact-2026-09-04`) replaces older turns with a summary when you decide. Like the tool feature, it helps keep the history append-only.

**Task: change the advisor.** In the advisor tool (beta), an advisor model gives advice to the executor model. Its `model` value sits in `tools`, so apply a new value to new conversations. If an open conversation must continue, send the `thinking-binding-controls-2026-08-01` beta header and this setting, which drops the affected blocks instead of failing:

```json
{"thinking": {"type": "adaptive", "block_binding": {"prefix_mismatch_behavior": "drop_block"}}}
```

Use it as a stopgap, because dropping blocks can raise output tokens.

**Task: pick the advisor value.** Every executor model accepts `claude-fable-5-2`, so it works when the executor stays put and only the advisor moves. Its advice comes back encrypted. Check any code that reads the advice text before rollout.